`helm install` deploys the Anthropic Helm chart for MCP tunnels, a research preview feature of Claude Platform. The chart puts the tunnel stack on a Kubernetes cluster as a single Deployment and attaches it to a tunnel. For chart version 2.1.0, the command names the release `mcp-tunnel`, creates the `mcp-tunnel` namespace and reads settings from `values.yaml`:

```bash
helm install mcp-tunnel \
  oci://us-docker.pkg.dev/anthropic-public-registry/charts/mcp-tunnel \
  --version 2.1.0 \
  --namespace mcp-tunnel --create-namespace \
  -f values.yaml
```

The invocation is identical with programmatic access (Workload Identity Federation) and without it (manual provisioning).